Model builder is the Anthropic agent template that builds and maintains financial models. It draws on three kinds of input: filings, data feeds, and analyst inputs. Anthropic ships it as one of ten pre-built finance agent reference architectures for Claude, in the research and client coverage group, and firms can customize it to their modeling standards, data sources, and review steps.